Luis is writing test fixtures for a tool that displays an agent's note history. He wants a realistic record of a freshly added note whose text has never been scrubbed, and he is unsure what such an entry looks like.

The example response for List Memory Versions on Amazon Bedrock, a beta endpoint of the Claude API, provides a model. Its one memory version includes these fields:

```json
{
  "operation": "created",
  "path": "/preferences/formatting.md",
  "redacted_at": null,
  "redacted_by": null
}
```

`operation` gives the kind of change, here `created`; the other possible values are `modified` and `deleted`. `path` is the memory's path at the time of the write, and `/preferences/formatting.md` reads like a file location. Both `redacted_at` and `redacted_by` are `null` because this version has not been redacted. A fixture for a redacted version would instead set `path` to `null` and fill in those two fields.